Tokens consumed by a Claude Enterprise organization at 09:00 usually show up in reports by 13:00 the same day, but the wait might extend to 09:00 the next morning. Even then the numbers may be revised, and a finished month has no set date on which its values become final. This timing, typically 4 hours and up to 24, describes the cost and usage endpoints of the Claude Enterprise Analytics API.